Default effort on Claude Fable 5 bought nothing measurable over `medium` in Anthropic's tests on four benchmarks: WideSearch, DeepWideSearch, BrowseComp and GDPval. Effort is a setting chosen per request on Claude Platform that exchanges cost for intelligence. The finding held on each of the four benchmarks. It describes Claude Fable 5 on those tests, so a developer should verify it on their own tasks before relying on it.